After installing the Claude API's command-line tool on a computer that has a browser, a developer still needs credentials before a request can be sent. A browser-based OAuth flow with the Claude Console produces them, and they stay stored locally for the CLI's later API calls. The `ant` command that starts this flow is:

```bash
ant auth login
```